**Q: I saw a plugin called Bluesky Posts Skills in the Claude marketplace. It has Bluesky in the name, but I got the impression Bluesky itself isn't behind it. Am I right?**

You are right. Bluesky Posts Skills by Automations.app is a set of independent writing skills, and its developer is Automations.app. The skills are made for use with Bluesky, which explains the name. The plugin's marketplace listing states the relationship plainly: "Not affiliated with, sponsored by, or endorsed by Bluesky." That disclaimer covers three separate things, since Bluesky has no affiliation with the plugin, does not sponsor it and has not endorsed it.